**Q: We already have the earlier HIPAA setup for Claude Code and Cowork in local mode. Moving to the unified one shouldn't touch our network settings, should it?**

It can. Applying the unified HIPAA configuration on a Claude Enterprise plan turns off the **Allow network egress** toggle unless an Owner accepted its terms, and that holds for a move from the earlier configuration too. With the toggle off, the virtual machine that runs Cowork's shell commands in Claude Desktop reaches only `anthropic.com` and `claude.com` hosts, plus your OpenTelemetry collector if Cowork monitoring is set up.

If Cowork tasks need other hosts, ask an Owner to turn the toggle on under **Code execution** in **Organization settings > Capabilities**. Applying the unified configuration can turn off other settings as well.